**Q: Gamma's Claude 3 Haiku test: what was the number?**

Positive feedback for advanced use cases increased 30%. Gamma, the AI-powered presentation platform, got this result in an A/B test, a side-by-side comparison of Claude 3 Haiku against its existing large language model solution. Advanced use cases are harder tasks such as turning a long document into a presentation, as opposed to simple ones like one-line prompts in English. Before the test, feedback on these advanced cases had been about 50% positive and 50% negative. The figures come from Anthropic's customer story on Gamma.